The value-creation-plan skill in Anthropic's anthropics/financial-services repository groups five levers under the heading "Strategic / Multiple Expansion". Platform building uses add-on acquisitions and tuck-ins. A recurring revenue shift moves the business from project revenue to recurring or subscription revenue. Market positioning means category leadership and brand building. Management upgrades are key hires that professionalize the business. ESG / governance (ESG stands for environmental, social and governance) covers board formation and reporting improvements.